A product designer worries that people will think a browser research bot has frozen, since a brief can take minutes, and asks for a "typing" animation. Vercel's Chat SDK web adapter has no typing indicator: `startTyping` is a no-op there.

Anthropic's Chat SDK × Claude Managed Agents quickstart (`anthropics/claude-quickstarts`, `managed-agents/chat-sdk`) uses the response itself as the progress UI. `useChat`, which the page uses to post messages, derives its `status` from the response. The value sits at `"streaming"` from the moment the adapter opens the stream until the turn ends, so the page shows a working indicator for the whole research run with no extra plumbing.

A second signal lasts longer. The agent sends an "on it" acknowledgment, prompted in `setup/agent-config.ts`. That acknowledgment is a real `agent.message` event, and it serves as the durable progress signal.